How users feel about a product is gauged, in the metrics-review skill of Anthropic's product-management plugin, through Net Promoter Score (NPS), Customer Satisfaction Score (CSAT), the volume and resolution time of support tickets, and app store ratings with review sentiment. That group is the satisfaction category of the skill's L1 health indicators. The question of whether value turns into revenue is answered by freemium free-to-paid conversion, monthly or annual recurring revenue (MRR/ARR), average revenue per user or account (ARPU/ARPA), revenue growth from existing customers, and net revenue retention counting expansion and contraction. That group is the monetization category.